A consultant bootstrapping a client's Anthropic organization wants one unattended pipeline to create every machine identity, including a powerful one with administrative standing. That last identity may need a person involved. With the Claude API's beta Create Service Account endpoint, `POST /v1/organizations/service_accounts`, creating a service account whose `organization_role` is `admin` may require an interactive credential: a user OAuth token or a Console session.

He plans a manual step for it. He logs in for an OAuth access token with the `org:admin` scope:

```bash
ant auth login --scope org:admin
```

Then he sends this body with the token as the bearer value:

```json
{"name": "client-org-admin", "organization_role": "admin"}
```

An Admin API key is no substitute, since this endpoint does not accept one.